# Scenario: registering a Node MCP server with Claude for Desktop on Windows

A developer has a TypeScript MCP (Model Context Protocol) weather server in `C:\projects\weather`, with the built file at `build\index.js`, and wants Claude for Desktop on Windows to launch it.

The settings live in `claude_desktop_config.json`. With VS Code installed, PowerShell opens the file with the command below, and the developer creates the file if it is missing.

```powershell
code $env:AppData\Claude\claude_desktop_config.json
```

Claude for Desktop needs the server's absolute path. Typing `cd` in Command Prompt from the project folder prints `C:\projects\weather`. That string cannot go into JSON unchanged: each backslash must be doubled, or replaced by a forward slash. The developer doubles them:

```json
{
  "mcpServers": {
    "weather": {
      "command": "node",
      "args": ["C:\\projects\\weather\\build\\index.js"]
    }
  }
}
```

Writing `"C:/projects/weather/build/index.js"` would be just as acceptable. Either way, the entry names a server "weather" and has Claude for Desktop start it by running `node` on that file.

One adjustment may still be required. The `command` field sometimes needs the complete path to the `node` executable in place of the bare word, and `where.exe node` reveals it on Windows.

A teammate on another system follows the same pattern with different details. On macOS the file is `~/Library/Application Support/Claude/claude_desktop_config.json`, and on Linux it is `~/.config/Claude/claude_desktop_config.json`. On both, `pwd` gives the absolute folder, `which node` locates the executable, and `args` takes the form `["/ABSOLUTE/PATH/TO/PARENT/FOLDER/weather/build/index.js"]`.